# Worked example: a first day with Claude Code 2.1.92 on Amazon Bedrock

Priya joined a team that used Claude Code through Amazon Bedrock. Her machine had version 2.1.92, released April 4, 2026.

**Signing in.** At the login screen she selected "3rd-party platform", which led to the interactive Bedrock setup wizard added in that version. The wizard took her through AWS authentication, region configuration, credential verification and model pinning.

**Learning the tool.** She then ran `/powerup`. The command had arrived in 2.1.90 (April 1, 2026) and offered interactive lessons on Claude Code features, with animated demos.

**Choosing a renderer.** To avoid flicker in her terminal, she relaunched with an opt-in variable from 2.1.89 (April 1, 2026):

```bash
CLAUDE_CODE_NO_FLICKER=1 claude
```

This selected flicker-free alt-screen rendering with virtualized scrollback.

**Turning on vim mode.** An older team note told her to type `/vim`, but 2.1.92 had removed that command, along with `/tag`. She opened `/config` and used Editor mode to toggle vim mode. Curious about what else had changed, she ran `/release-notes`, which the same release had made an interactive version picker, and chose the version she wanted to read about.

**Reading a teammate's session name.** A colleague mentioned a Remote Control session with a name shaped like `myhost-graceful-unicorn`. The first part was his machine's hostname, which 2.1.92 had made the default prefix for Remote Control session names. He explained that `--remote-control-session-name-prefix` overrode that default.